`fallback-credit-2026-06-01` and `fallback-credit-2026-07-01` are the two beta headers accepted wherever fallback credit is offered. That covers the Claude API, Microsoft Foundry, Claude Platform on AWS, Amazon Bedrock, Amazon Bedrock (bedrock-runtime), Claude Models on Google Cloud (Anthropic managed) and Claude Models on Google Cloud (Google managed). Fallback credit is a beta on the Messages API that bills a retry of a refused request as if the conversation had started on the fallback model. Supported models still vary from one platform to another.